**Questions and answers before adopting the Claude Messages API**

*Where can I run it, and is it in beta?*
The Messages API is marked stable everywhere it is listed. That covers Microsoft Foundry, Claude Platform on AWS, Amazon Bedrock, Amazon Bedrock (bedrock-runtime), the Anthropic managed and the Google managed versions of Claude Models on Google Cloud, and the Claude API itself.

*Is it eligible for zero data retention?*
Yes. Zero data retention (ZDR) eligibility covers standard API calls for generating Claude responses. Covered Models are subject to restrictions.

*Must every `assistant` turn be real model output?*
No. Earlier turns can be written by you. This `messages` value for the Python SDK is valid even when Claude never said "Hello!":

```python
messages=[
    {"role": "user", "content": "Hello, Claude"},
    {"role": "assistant", "content": "Hello!"},
    {"role": "user", "content": "Can you describe LLMs to me?"},
]
```

The last entry follows separate rules, because an `assistant` message in that spot is a prefill, meaning text that Claude is asked to continue.

*Can the API remember the conversation for me?*
For a short time, it can. With message threads, which are in beta, later requests carry only new messages. Plan on a thread expiring 5 minutes after the last stored response, and note that no thread survives more than 1 hour past its last use. Your application still needs its own complete copy of the conversation.